The `auto` permission policy in Claude Managed Agents (beta) gives each tool call one of three outcomes. A call the server determines to be safe is allowed, as it would be under `always_allow`, the policy that runs calls without a check. A call the server evaluates as high-risk is denied. When the server reaches no determination, the call pauses for your approval, as it does under `always_ask`, the policy where each call waits for you.